**Two people updating the same published page**

Mei and a teammate both maintain a project status page that Claude Code publishes as an artifact. Mei works in a local session. Each time her teammate published, Claude used to wake up and respond unprompted, and she also feared overwriting his edits with her older copy.

Claude Code 2.1.274 (September 17, 2026) changed both behaviors. In local sessions, a new artifact version published elsewhere stopped starting a turn. Claude learns of that version from a later Artifact tool result, so it may not know about the teammate's update until it next uses the tool.

The release also guarded the publish step. A publish built on an older version began to be stopped before it is sent, and the newer page comes back to merge. For Mei, Claude can fold in the teammate's changes and then publish again.